Session-level configuration updates came to Claude Managed Agents on May 19, 2026. From that date, a developer could update two things associated with an active session: the agent's MCP server configuration and the agent's tool configuration. The word "active" is the point of the change, since the update applied to a session that was already in progress rather than only to one that had yet to begin.